Finding an open slot, answering a meeting invitation and getting ready for a meeting are tasks that Claude can take on when it is connected to the user's calendar. The same connection lets Claude look up events by searching, check whether the user is available, and add or change events. These abilities are the ones stated by the Claude marketplace listing for Google Calendar, and they apply after Google Calendar has been connected to Claude.